**Design note: pointer and key handling for a task-board agent**

Our agent tidies a web task board through the Claude API's browser use tool (`browser_toolset_20260801`). Cards are selected with clicks, moved by dragging, and the board pans while an arrow key is held. We run the browser ourselves, so this note records what our handlers must support.

**Selection.** All five click members share one input shape: `left_click`, `right_click`, `middle_click`, `double_click` and `triple_click` take a `target`, optional `modifiers` and an optional `tab_id`. The `target` can be a coordinate or a referenced element. One shared handler covers them. It holds the `modifiers` chord, for example `"shift"` or `"ctrl+shift"`, for the length of the click, which our board uses for multi-select.

**Moving cards.** Drags work on coordinates only. `left_click_drag` does the whole gesture in one call: press at `from`, travel to `target`, release. Our columns highlight only after the pointer lingers, so we also keep the two-part form. `left_mouse_down` presses and holds the left button at a coordinate, and `left_mouse_up` releases it at a coordinate. The handler has to preserve the button state between those calls.

**Timing.** `hold_key` keeps the key or chord in `text` down for `duration` seconds, and `wait` simply pauses for `duration` seconds. Both allow 0 to 30. The API states that range to Claude without enforcing it, so we check it in Python:

```python
def check_duration(duration):
    if not 0 <= duration <= 30:
        raise ValueError("duration must be between 0 and 30 seconds")
```

The same reasoning applies to coordinates, which we validate against the viewport before any press or drag.